**Designing a multiagent setup: cheap workers that escalate hard subtasks to one shared advisor. Is that supported in Claude Managed Agents?**

No. In Claude Managed Agents (beta), only the primary thread, where the coordinator runs, can consult the advisor, which is the model set in the `advisor` member of `multiagent`. Subagents on the roster have no access to it.

The advisor is also absent from the delegation tools. The coordinator's `list_agents` tool doesn't show it, and `send_to_agent` can't reach it, because it isn't a roster agent.

A worker can still send a report or a question back to the coordinator. The coordinator is then the one able to consult the advisor, so design the escalation path to go through the primary thread.